**Guest and shared channels in Claude Tag**

Guest channels and channels shared with another company are governed by an admin setting in Claude Tag. The setting determines whether Claude answers in such a channel at all. Where Claude does answer, it keeps to that channel and does not search the rest of the workspace from there. A team that wants to know whether Claude is allowed to respond in a channel with guests depends on what its admin has chosen.